Thousands of archived oral-history transcripts need tagging, and the university developer in charge has to put a number in a grant application. She knows the base rates for Claude Fable 5.1, $10 input and $50 output per million tokens (MTok). She has heard that bulk jobs and repeated instructions cost less, and her notes hold figures copied from assorted blog posts.

Claude Platform keeps the full price list, batch discounts and prompt caching rates included, on its Pricing page: https://platform.claude.com/docs/en/about-claude/pricing.

On Claude Fable 5.1, the Batch API takes 50% off input and output. A 5m cache write costs $12.50 / MTok, a 1h cache write $20 / MTok, and a cache read $0.25 / MTok. Cache reads are priced differently by model: 2.5% of base input on Claude Fable 5.1, but 5% on Claude Opus 5.6. She looks up each candidate model separately.